**Revoking Claude Tag credentials while keeping history**

An admin can pull a set of credentials from every place Claude Tag used them in Slack and still leave memory, routines and session transcripts intact. The revocation isn't always immediate, since a session already running may hold a revoked credential briefly until the change reaches it. There is also a side effect for a channel rule that relied on that bundle alone, because the rule loses its environment as well. The action is on the bundle's page, in its menu, and is called **Delete bundle**.